Say a team added its own MCP server as a fourth service in the `docker-compose.yaml` of a Claude Enterprise MCP tunnel, next to `setup`, `mcp-proxy`, and `tunnel-client`. That extra service means changes must go out the standard way, with a gap. The same is true if the file has a named volume or any of `container_name`, `ports`, `networks`, or `name`, if the tunnel is not below its tunnel client limit, or if the MCP servers sit on the current project's Docker network. Only an install that is clear of all these cases qualifies for the no-gap Docker Compose change, which runs a second Compose project alongside the first.